**The `thinking-display-updates-2026-08-18` beta**

`thinking-display-updates-2026-08-18` is the beta to send when an application wants Claude Opus 5.6's longer progress updates to be visible. Pair it with this setting:

```text
thinking: {"type": "adaptive", "display": "updates"}
```

Progress-update `thinking` blocks, empty by default, then each contain a summary of their update, and the model's reasoning remains hidden. To cover short and long updates alike, show users the `text` blocks together with every `thinking` block that has text.